**Specialist subagents: three things set per role**

A specialist subagent, as built in the Claude Cookbook multiagent recipe for Claude Managed Agents (beta), is a teammate that a coordinator agent calls on for one job. Three things are specific to each one: a system prompt describing its job, an output shape for its report, and a tool list limited to what that job needs. The researcher gets web search and returns priorities, recent moves, pain points and sources. The case-study picker reads the local library and returns picks. The pricing modeler works from `pricing_rules.md` and the seat count, and returns options.